The trade-study-report skill in Anthropic's Claude for Manufacturing plugin gives every score a basis, shown per cell and counted in the memo header. There are three:

- `analysis`: a result from simulation, test or the variant manifest's `analysis_results`, such as FEA deflection 0.12 mm.
- `estimate`: computed from model values by a stated formula, with its inputs, such as stiffness scaled as t³ from `wall_thickness`.
- `judgment`: a person's rating, such as "Machinability 3 of 5, J. Okafor".